**Q: Which tools in Reco's Claude connector cover alerts, events and logs? I want the exact names.**

Six of the 24 tools on Reco's Claude marketplace listing concern threats and events:

- `list_events`
- `list_threat_alerts`
- `get_threat_alert`
- `list_threat_detection_policies`
- `list_exclusions`
- `list_audit_logs`

Threat alerts have two tools, the plural `list_threat_alerts` and the singular `get_threat_alert`. The latter is the only name among the 24 that starts with `get_` instead of `list_`. All six belong to Reco's MCP server, which connects Claude directly to a Reco tenant. According to the listing, access never exceeds what the connected OAuth login or scoped API key is already authorized to see.